To confirm that a Claude Agent SDK session has gained the tool an agent uses for returning schema-validated JSON, an application can inspect the session's tool list. Once `outputFormat` (TypeScript) or `output_format` (Python) is set, Claude Code adds a tool named `StructuredOutput`, even though no application code declared it. The place where it is listed is the `tools` array of the system init message.